An engineer at an energy consultancy spends months at a time on long technical reviews and wants to know whether anyone in a demanding, safety-focused field has shortened that kind of work with AI.

A customer working in nuclear gave an example in Anthropic's announcement that Claude was generally available in Microsoft Foundry. The customer said: "Between Anthropic and Azure, we get the best capabilities in the world and we get the best security in the world. And that's exactly what nuclear needs."

The customer then gave a figure, saying this pairing was "how we compressed a safety analysis that would have taken 200 human days into a single day." The number is the customer's own claim and concerns one analysis.